**Dashboard specification: splitting the "429" panel**

*Problem.* Our monitoring shows one line for every HTTP 429 returned by the Claude API. Several unrelated causes share that status, so the line cannot tell the team what to do. This specification replaces it with three series.

*Series A: throughput limits.* This series covers requests per minute (RPM), input tokens per minute (ITPM) and output tokens per minute (OTPM). Plot our token volume next to our request count, because the Claude API returns a 429 when either token limit is exceeded, whatever the number of requests.

*Series B: spend cap.* On the Messages API, a 429 whose `error.details.error_code` equals `enforced_spend_limit_reached` means that the usage tier's monthly spend cap has been reached. Retries fail until access resumes, so a single event in this series should notify a person. The Python check below takes the parsed JSON error body.

```python
def is_spend_cap(body):
    details = body.get("error", {}).get("details") or {}
    return details.get("error_code") == "enforced_spend_limit_reached"
```

*Series C: schema compilation.* Our calls to Claude Opus 5.6 and Claude Sonnet 5.6 include JSON output schemas, which define the structure of the JSON reply. On these two models the organization has a share of time for compiling such schemas, and exhausting it yields the error code `schema_compilation_rate_limit_exceeded`. The Claude API reports this as a 429. Amazon Bedrock and Vertex AI report it as a 529, so traffic sent through those platforms must feed this series from 529 responses, or the panel will undercount the condition.

*Acceptance.* An engineer looking at the panel can say whether a spike comes from throughput, spending or schema compilation without opening raw logs.